A statistician fears that an automated effort on her convergence question will spend rounds on literature overviews and tidier write-ups while the real gap sits untouched. The targeting rule of `/math-proof:siege` (math-proof plugin) applies every round and guards against that. At least half of the queries the judge sub-agent composes, rounded up, must attempt open questions the run itself has flagged: those named in result files, OPEN claims in the ledger, and open gaps in the running summary. With five queries, at least three qualify. Each one has exactly this first line:

```
kind: attempt
```

It also names the specific open question it attempts. An attempt query tries to settle that question by proving it, refuting it, or reducing it to something strictly easier. Surveying it, re-deriving known ground around it, or polishing the document does not count.